Founders who are building in stealth, companies that are growing fast and investor interest that is just emerging are all things a Claude user can look for with one marketplace plugin, by that plugin's own account. The listing's wording is "Spot founders building in stealth, fast-growing companies, and emerging investor interest." The claim belongs to Specter, whose plugin appears under "Company discovery & research."